**Surely `\b` is basic regex? The Claude API rejected my tool over it.**

*Strict tool, `pattern` is `\bINV-[0-9]+\b`.*

Common as it is, a word boundary is one of the features strict mode can't compile in a strict tool's `pattern`. The request fails with `Unsupported regex feature in pattern field: ...`. Backreferences and large `{n,m}` ranges are other examples that trigger the same message, and those three aren't necessarily the full list.

Simplifying the pattern resolves it, so rewrite yours without the two `\b` tokens. Don't swap in a lookahead or lookbehind as a substitute, because those fail too, with a different error: `Invalid regex in pattern field: ...`.